`IMeetingVideoCtrlEvent`, the Zoom Meeting SDK's video event interface, has required callbacks beyond those for camera control and video order. The Zoom plugin's `CameraControlManager` example class implements seven of these others as empty stubs, overriding each with an empty body. The code below lists them with their exact signatures.

```cpp
void onUserVideoStatusChange(unsigned int userId, VideoStatus status) override {}
void onSpotlightedUserListChangeNotification(IList<unsigned int>* lst) override {}
void onHostRequestStartVideo(IRequestStartVideoHandler* handler) override {}
void onActiveSpeakerVideoUserChanged(unsigned int userid) override {}
void onActiveVideoUserChanged(unsigned int userid) override {}
void onUserVideoQualityChanged(VideoConnectionQuality quality, unsigned int userid) override {}
void onVideoAlphaChannelStatusChanged(bool isAlphaModeOn) override {}
```